**Saved Claude Code sessions cleaned on load**

Loading or previewing a saved session over a direct connection to the Anthropic API makes Claude Code strip any tool content that API would not accept. Versions before v2.1.246 don't do this. The session keeps working without the stripped content, and there is nothing for you to fix. Where the stripped material had been positioned between two thinking blocks, Claude Code leaves a one-line marker in its place: `[Unsupported tool content removed]`.